Two jobs at a pharmacy chain share one saved position in the claude.ai chat list. The backfill reads chats in the order they were created, and the refresher reads them by last update. The refresher gets a 400 error whenever it picks up the backfill's position.

In organization-wide queries to the Compliance API's `GET /v1/compliance/apps/chats` (Claude Enterprise organizations only), cursors are opaque and bound to the sort key. An `after_id` issued under one `order_by` value is rejected with a 400 error under the other, so each job needs its own stored cursor.

Time filters follow the same pairing:

- The backfill uses the default `order_by=created_at` with `created_at.*` bounds, such as `created_at.gte`.
- The refresher uses `order_by=updated_at` with `updated_at.*` bounds, such as `updated_at.gte`.

If a job changes its sort key, its earlier cursor no longer applies.